**Where do service accounts live in the Python client?**

*First time touching organization admin in the Anthropic Python SDK. I need to set up a service account, look it up later, tweak it, and list them. Any pointers?*

Look under `client.organization.service_accounts`. Setting one up is `create(**params)`, which posts to /v1/organizations/service_accounts. Looking it up is `retrieve(service_account_id)`, a GET on /v1/organizations/service_accounts/{service_account_id}. Changing it is `update(service_account_id, **params)`, a POST to the same ID path. All three yield a `ServiceAccount`. For the list, `list(**params)` sends GET /v1/organizations/service_accounts and returns `SyncPageCursor[ServiceAccount]`.

```python
accounts = client.organization.service_accounts
account = accounts.create(**params)
account = accounts.update(service_account_id, **params)
page = accounts.list(**params)
```